When code reading a Claude API stream needs to know that the message has finished, the signal is an event sent once at the end, named `message_stop`. Metadata about the message comes at the opposite end, in an event sent once at the beginning, named `message_start`. This Python SDK example reacts to both:

```python
with client.messages.stream(
    model="claude-opus-5-6",
    max_tokens=64000,
    messages=[{"role": "user", "content": "Hello"}]
) as stream:
    for event in stream:
        if event.type == "message_start":
            print("message began")
        elif event.type == "message_stop":
            print("message complete")
```